# Ownership compared: what the Plugins API can do to each kind of plugin

A Claude Enterprise organization's inventory holds organization-owned plugins and member-owned plugins. The Plugins API gives an administrator fewer controls over the second kind.

| Action | Organization-owned | Member-owned |
| --- | --- | --- |
| Change the served version | Allowed | `403` |
| Withhold reversibly | Through installation settings | Not possible through this API |
| Delete | `manual` marketplace only | `manual` marketplace only |
| Removed along with a delete | Its installation settings | Its shares, and the owner's access |

**Organization-owned plugins** can be hidden from members and restored later. Set the organization-wide installation setting to `not_available`. If the plugin was inheriting its marketplace's default, it now has its own setting, and removing that setting afterward puts it back on the default. Next, read `GET /v1/organizations/plugins/{plugin_id}/installation_settings` and either remove each group setting or set it to `not_available`, since members of a group follow the group's setting over the organization-wide one. Issue these writes sequentially, not in parallel. A plugin that is already in a Claude Tag Bundle keeps loading there despite these steps.

**Member-owned plugins** can be withheld through the API only by deletion. `DELETE /v1/organizations/plugins/{plugin_id}`, which needs the `write:plugins` scope, works when the plugin's marketplace is `manual`, even if the member has left the organization. The result is permanent: the shares that the member granted are withdrawn, and the plugin disappears for its owner as well.

A plugin in a marketplace synchronized from Git answers a delete with `400`. It is removed by taking it out of the repository or by removing the marketplace in claude.ai.